**Q: I've brainstormed about a dozen ways to speed up our Claude agent and can't rank them by gut feel. Can the claude-api skill compare them all?**

Yes. The skill's `latency-optimize` workflow includes a search procedure, with its own reference under `shared/latency-optimization/`, for weighing many candidate changes against each other on an eval. An eval here is your project's test of answer quality.

The eval matters because no change counts as a win until quality is shown to hold and a measurement shows the wait fell on your workload. An unattended search is a supported way to work, but billed runs need your yes or a budget you named. Expect honest outcomes: "can't tell" when a difference is inside the noise, or "no changes recommended".